Status for Claude's search results feature, which cites developer content sent in `search_result` blocks, is stable on all seven platforms that offer it. They are the Claude API, Claude Platform on AWS, Amazon Bedrock, Amazon Bedrock (bedrock-runtime), Microsoft Foundry, Claude Models on Google Cloud (Anthropic managed) and Claude Models on Google Cloud (Google managed). The feature is also eligible for zero data retention (ZDR), although restrictions apply to Covered Models.